**Resumable Messages recovery without a token, in brief**

Resumable Messages (Claude Platform, beta) normally resumes a turn with a resumption token. For an unfinished turn with no token that can be used, it leaves three choices: retry an earlier resuming request, start again, or ask Claude to continue. A full context window narrows this, since the developer then has to shorten the conversation and start again. Stops with the reason `end_turn` or `tool_use` fall outside these choices and follow their own steps.